Before promising a delivery date, the lead developer at a language-learning app wants to know whether her onboarding script can hand out Claude's Slack tool access through code, and how settled that interface is.

The interface is the Claude Tag API. It includes the endpoints for Bundles, the named sets of access (connectors, repositories, plugins, credentials, domains) that get attached to Slack channels or workspaces. Three facts belong in her plan:

- **Status:** the Claude Tag API is in beta.
- **Beta header:** `experimental-claude-tag-2026-10-21`.
- **Availability:** Claude Enterprise organizations only.

Her first check is therefore whether the company is a Claude Enterprise organization. If it isn't, the API is not available to it. If it is, the Python SDK exposes the Bundle calls under its beta namespace, at `client.beta.organization.claude_tag.bundles`, and the project plan should record that the script depends on a beta.